Targeted questions, benchmarks, and red flags to probe are the materials Claude is told to generate ahead of a diligence meeting or expert call in the private-equity plugin of anthropics/financial-services, a GitHub repository from Anthropic. To produce them, Claude is first instructed to load the `dd-meeting-prep` skill. Both steps, loading the skill and generating the three kinds of material, come from a single sentence in the file that defines the `/dd-prep` slash command.